**Q: Is there a checklist for when Code sessions in Claude Desktop on 3P won't start through our corporate launcher?**

Three areas are worth checking when Claude Desktop on 3P can't use the launcher that your organization named for starting Claude Code:

1. **The launcher file or value.** The file may be missing or not executable, or the value may not follow Claude Code's launcher value format.
2. **The Claude Code version the launcher runs.** A version that Claude Desktop doesn't accept produces a card, such as `Your organization's launcher started a different Claude Code version`.
3. **The checks on an SSH host.** These concern the version check and a launcher that runs its own copy of Claude Code.

The list isn't exhaustive, so a session can fail to start for other reasons even when all three look correct.